How large is a market, how fast is it growing, and what is the forecast? Which vendors rank where by revenue and share? Questions like these, along with questions on IT spending, vertical spending, MarketScape positioning and competitive strategy, can be put to Claude by IDC subscribers who have added the right plugin. That plugin is IDC Quanta, listed in the Claude marketplace, and it needs an IDC subscription.